# Test plan: four cases for a thread interrupt wrapper

This plan covers a Python function that stops agents in a Claude Managed Agents multiagent session, where each agent works in its own session thread.

**Environment.** Session threads are in beta under the header `managed-agents-2026-04-01`. The beta is offered on the Claude API, Amazon Bedrock, Claude Platform on AWS, and Claude Models on Google Cloud (Anthropic managed). Configure test agents with supported models, such as `claude-haiku-5-5`, `claude-haiku-4-5-20251001`, `claude-sonnet-5-6`, `claude-sonnet-4-6`, `claude-opus-5-6`, `claude-opus-4-8`, `claude-opus-4-5-20251101`, `claude-fable-5-2` or `claude-mythos-5-2`. These cases assume a session without workflow runs.

**Call under test.** The session ID goes first, and the thread ID travels inside the event:

```python
client.beta.sessions.events.send(
    session.id,
    events=[{"type": "user.interrupt", "session_thread_id": thread.id}],
)
```

| Case | Setup | Expected result |
| --- | --- | --- |
| 1 | Subagent thread blocked on `requires_action` | Every pending tool call gets an error tool result, and `session.thread_status_idle` arrives again with `stop_reason: end_turn`. |
| 2 | Child thread idle with `end_turn` or `budget_reached` | Nothing changes. |
| 3 | Terminated thread | The request fails with a 400 error. |
| 4 | `session_thread_id` absent | All non-archived threads are interrupted, including the primary thread. |

For case 1, assert the exact error text: "Tool execution was interrupted before completion. Please retry." Do not wait for model output, because the platform moves the thread to `end_turn` directly without sampling the model.

Case 4 guards against a wrapper that drops the field by accident and stops the whole session. Teams that port these tests should look for `sessionThreadId` in Java, `sessionThreadID` in PHP, and `SessionThreadID` in C# and Go.